# Which ports a Claude Tag network rule covers

Port 443 is the only port covered when an allow rule on a Claude Tag Bundle names none, while a block rule that names none covers all ports. Opening every port with one null value is not available to an allow; it has to list each port number it needs. The field that controls this is `match.ports`, sent to the beta Claude API endpoint `POST /v1/organizations/claude_tag/bundles/{bundle_id}/domains` when creating the rule, which is called a Bundle Domain.

```json
{
  "action": {"type": "block"},
  "match": {"hosts": ["example.com"], "ports": null}
}
```

Here null, the default for blocks, refuses requests on any port.